Pulling information out of scientific documents, writing regulatory documents with citations, and running complex processes end to end are three distinct jobs in life sciences operations. Each has a matching agent type: document processing agents for the first, technical documentation agents for the second, and multi-step workflow agents for the third. Anthropic's customer case study identifies these as the three kinds of specialized agent that Bluenote built using Claude.